A 404 on a Claude Tag Slack workspace identifier that used to work can mean the workspace was removed and set up again. That process assigns a fresh identifier, and the old one goes on answering 404. Looking the workspace up by Slack's identifier reveals the replacement, which the Anthropic Terraform provider supports through `slack_workspace_id` on `anthropic_beta_claude_tag_slack_workspaces`. The value in question is the workspace's `id`, prefixed `slws_` and stable while the workspace remains set up.

```hcl
data "anthropic_beta_claude_tag_slack_workspaces" "lookup" {
  slack_workspace_id = "T0123ABCD"
}
```